An annual authorization, an officer appointment, an equity grant or a standard contract approval is a day-to-day board action, and when the user's repository or seed documents hold a direct precedent for it, a clean draft can be built by adapting a closely matching earlier consent to the action at hand. Consents of that kind are the intended use of the written-consent skill, which is part of the corporate-legal plugin in Anthropic's GitHub repository anthropics/claude-for-legal.